**When the C# SDK's Google Cloud integration moved to v1 endpoints**

The move to the v1 endpoints in the Google Cloud integration of Anthropic's C# SDK happened on 2026-10-20. A developer tracing when a C# application on this integration started using those endpoints can tie the change to one package release: version 0.3.0 of Anthropic.GoogleCloud. That release was published six days after 0.2.0, and it listed the endpoint switch among its features.